**Half our services post to `/v1/chat/completions` and the other half to `/v1/responses`. For a Claude evaluation, do both groups carry over?**

Only the first group does. Anthropic's OpenAI SDK compatibility layer, which lets OpenAI SDK code call the Claude API, works with Chat Completions (`POST /v1/chat/completions`). OpenAI's Responses API (`POST /v1/responses`) is not supported.

The services built on Responses need their calls rewritten as Chat Completions before they can reach Claude this way. In the Python SDK, with a client whose base URL is `https://api.anthropic.com/v1/`, the supported call looks like this:

```python
response = client.chat.completions.create(
    model="claude-opus-5-6",
    messages=[{"role": "user", "content": "Summarize this ticket in one line."}],
)
```